# Planning to switch off Access Transparency: what happens to the log

**Situation.** Your organization intends to stop using Access Transparency, perhaps temporarily, and you run Anthropic's `axt-verify` tool against its transparency log (beta, read through the Compliance API).

**What Anthropic does.** It deletes nothing. The log remains readable and verifiable at the same endpoints. If you enable the feature again, new events join the same log, and consistency proofs reach across the period in between.

**What to do**

1. Leave the scheduled verification in place and keep running it as before. Verification was never mandatory, since Anthropic maintains the log whether or not anyone checks it. It is how you check the log for yourself.

2. Keep archiving checkpoints, the signed statements that commit to the log's contents. `--save` writes the verified checkpoint verbatim, and the file belongs in storage you control:

```bash
axt-verify --org "$ORG_UUID" --state "$STATE_FILE" \
  --save "$CHECKPOINT_FILE" run
```

3. Test an old archive with `--from FILE`. The log must prove that it still extends that checkpoint, or verification fails. If the signing key for that archive has rotated out since, use `--from-trusted`.

4. Retain your exported Access Transparency events. At any later date, `axt-verify events FILE` can prove that those copies are still committed under the current checkpoint.

5. Use the retained export as a baseline. `events FILE` never re-reads the Activity Feed, so it cannot notice a change on the feed itself. To look for one, re-export the same range and compare it with your copy.

6. If an auditor is to check a sample of those events, give them the sample and an API key with the Activity Feed scope. They follow the same steps you do.